Kwame juggles a dozen client repositories, on a Mac at home and a Windows PC at the office. He has been copying the same folder of agent instructions into each repository and wants Claude Code to have it everywhere.

The folder is the `create-mcp-app` skill, which teaches an AI coding agent to build MCP Apps, interactive UI applications for the Model Context Protocol (MCP). A global install in Claude Code makes it available in all projects. After cloning `https://github.com/modelcontextprotocol/ext-apps.git`, he copies the skill to `~/.claude/skills/` on macOS or Linux:

```bash
cp -r ext-apps/plugins/mcp-apps/skills/create-mcp-app ~/.claude/skills/create-mcp-app
```

On Windows the directory is `%USERPROFILE%\.claude\skills\`, and the PowerShell command is:

```powershell
Copy-Item -Recurse ext-apps\plugins\mcp-apps\skills\create-mcp-app $env:USERPROFILE\.claude\skills\create-mcp-app
```

Kwame runs the matching command on each of his two computers.